Samuel ships a deployment plugin to the other engineers at his startup and wants one Claude Code slash command that walks a newcomer through setup. He needs an outline to start from.

The plugin-dev plugin's command-development skill offers a basic interactive command template with four steps. Step 1 gathers configuration with the AskUserQuestion tool, and the command's Markdown spells out each question's header, question text, options and any `multiSelect` setting:

```markdown
**Question 2 - Environment strategy:**
- header: "Environments"
- question: "How many environments do you need?"
- options:
  - Single (Just production)
  - Standard (Dev, Staging, Production)
  - Complete (Dev, QA, Staging, Production)
```

Step 2 processes the answers, for example by parsing the deployment target and enabling selected features. Step 3 generates a configuration file, `.claude/plugin-name.local.md`. Step 4 confirms that the configuration was created and guides the user on next steps.